**Grading answers that have no answer key**

Eval cases come with expected answers, but the real requests a Claude application serves in production don't. They can still be scored. Write the rules for a good answer as a rubric, then give another model three things: the original input, the answer Claude produced, and that rubric. Human review doesn't disappear, since someone should occasionally read some answers to verify the grader's work. A model used this way is called an LLM judge.